A meeting-notes product has just switched its workspace to a new Amazon S3 bucket. Objects are arriving there, and the developer wants to delete the old bucket and its roles the same afternoon.

The old bucket has to stay for now. Under Enterprise Frontier Safeguards (EFS) customer-owned storage, in beta on Claude Platform, both the old bucket and Anthropic's access to it are kept until two conditions hold. Everything in the bucket must be past the retention period, and the bucket must no longer be listed under **Storage destinations**, which appears on the Data retention page of the Claude Console with **Organization** selected. The same rule covers stopping use of a bucket without a replacement. Even when both conditions are met, some objects stay in the bucket, so it might not be empty at that point.